**One new rule and one new tool, later in a session**

A booking agent on the Claude API, deep into a cached session, must start quoting prices in euros and also gain a refund tool. The currency rule is simple text. The refund tool needs its definition placed in a `tool_addition` block, sent with the `inline-tools-2026-09-15` beta header on a platform that accepts it, and a cache miss is still possible in certain cases. Both kinds of change travel in a mid-conversation system message, `{"role": "system"}`, provided the model supports that feature; Claude Sonnet 5 lacks it.